**Q: I duplicated my repo with `cp -al` to save disk space, and Claude Code won't create a worktree in the copy. Any way around it?**

Use a plain clone. Claude Code 2.1.323 (November 12, 2026) changed worktree creation to refuse checkouts whose `.git` folders are links or hold hard links. Copies made with `cp -al` were named as one example, and git-new-workdir layouts as another. The refusal comes from how the checkout's `.git` folder is built, so clone the repository normally and have Claude Code create the worktree from that clone.